**Showing the Claude API to a teammate who doesn't code**

*Our product manager wants to experiment with the Claude API ahead of the sprint. I'd rather not set up a terminal and an SDK on her laptop. Is there a browser option?*

Send her to playground, which is part of the Claude Console. The address is `platform.claude.com/playground`, and it lets you try the Claude API in a browser first. It works as a first step for developers too, before they build an integration. Once the team moves to code, requests go to `https://api.anthropic.com`, and using the Claude API takes a Claude Console account from `https://platform.claude.com/` plus a way to authenticate.